Questions about what pupils get wrong in a topic can be answered from the misconceptions that Oak National Academy has documented. In Oak's plugin for Claude, one component brings those misconceptions up for the topic at hand, and for every one it also gives where the misconception appears in the teaching sequence along with a concrete response for the teacher. That component is called `find-misconceptions`.